# Design note: Claude Code on a network with gateway-only egress

**Context.** Developers reach the model provider through an LLM gateway, a proxy that the organization operates, and the network permits no other outbound destination. Gateway settings beyond the base URL and credential are meant to be set only when an administrator, egress rules or troubleshooting require them. Here the egress rules do.

**Problem.** The gateway carries model requests only. Claude Code separately contacts Anthropic and third-party services such as GitHub for version checks, telemetry, release notes and similar nonessential purposes. Those calls fail on this network and can surface in egress monitoring as blocked connections.

**Decision.** Set the following beside the gateway variables, either in the same shell exports or in the settings-file `env` block:

```bash
export CLAUDE_CODE_DISABLE_NONESSENTIAL_TRAFFIC=1
```

**Consequences.**

- Auto-updates stop. Updates have to arrive some other way, for example by package manager or managed distribution.
- Claude Code no longer runs the fast mode availability check. On the Anthropic API, `/fast` may then say that fast mode is unavailable, and restoring it takes the separate steps for using fast mode behind proxies and LLM gateways.

**Requests that remain.** Two kinds of request survive the variable, and each has a control of its own:

- The WebFetch tool's domain safety check continues to call `api.anthropic.com`. Since this network blocks that host, set `skipWebFetchPreflight: true` in settings.
- The first time someone starts an interactive terminal session, Claude Code still adds the official plugin marketplace. Stopping that requires the separate control for plugin marketplace requests.